The PIN in a Zoom Cobrowse SDK session is what the agent uses to join. In the typical flow described by the Zoom plugin's cobrowse-sdk skill, the customer is the party who starts the session, and the customer is the one who receives the PIN. The agent then joins that session using the same PIN. These two actions are the third and fourth steps of the lifecycle, following SDK initialization and the generation of role-specific JWT tokens.